**We set headers in three different places. Does `anthropic` 1.x care?**

*Some come from `default_headers`, some from `extra_headers`, and ops added `ANTHROPIC_CUSTOM_HEADERS`. Upgrading the Python SDK from 0.x soon.*

All three are header maps to inspect during the upgrade of the `anthropic` Python SDK to 1.x. Look for two things in them. One is duplicate casings, where the same header name appears spelled with different capitalization. The other is header values of type `bytes`.

```python
{"X-Team": "search", "x-team": "ranking"}   # duplicate casing
{"X-Team": b"search"}                       # bytes value
```

Search literally for `default_headers`, `extra_headers` and `ANTHROPIC_CUSTOM_HEADERS`, then read the map behind each hit. Add any with either trait to your upgrade checklist, and re-run the searches at the end to verify.